**Changing betas when retrying a refusal on another model**

A developer who moves a refused Claude API request to a fallback model may be tempted to adjust the betas to suit that model. Doing so breaks redemption of the fallback credit token, the beta feature's token that spares the retry a second charge for caching the conversation. Both requests need an identical set of betas, except for a few exempt ones such as the `fallback-credit` and `server-side-fallback` betas. When a non-exempt beta is added or removed, the reason reported in `usage.fallback_credit` is `body_mismatch`.